**New to this. The metadata for a Claude-generated file has both an `id` and a `filename`. Which is which, and which one would I show in a list for people to read?**

Show `filename`. In the Claude Compliance API's response from `GET /v1/compliance/apps/chats/generated-files/{claude_gen_file_id}`, `filename` holds the display name of the file that the assistant created via tool use. The `id` field is the generated-file id, an opaque string such as 'claude_gen_file_abc123' that identifies the file to the API and should not be parsed for meaning. Both fields are always strings, so unlike the other fields in that response, neither one comes back null.